The GrowthBook MCP Server, which connects AI assistants to the open source GrowthBook feature flagging and experimentation platform, includes tools for experiments and the data related to them. One of the four below creates an experiment, and the other three are get tools for experiments, metrics and attributes:

```
get_experiments
create_experiment
get_metrics
get_attributes
```